**Is `high` effort mandatory in the migrated Python request?**

*Copying Anthropic's Python migration example. It uses `high`. Required? And should 16000 shrink now that the 10000 budget is gone?*

`high` is only an example level. The original Claude API call used `claude-opus-4-6` with `thinking={"type": "enabled", "budget_tokens": 10000}`, which is extended thinking with a manual budget. The migrated call uses adaptive thinking, adds effort, and switches to the latest Opus model:

```python
client = anthropic.Anthropic()

client.messages.create(
    model="claude-opus-5-6",
    max_tokens=16000,
    thinking={"type": "adaptive"},
    output_config={"effort": "high"},
    messages=[{"role": "user", "content": "..."}],
)
```

As for the cap, `max_tokens=16000` is identical before and after, and it needs room for both thinking and response text. Pick your own effort by starting from the recommended levels and comparing them on your evaluations.